Wiring Claude activity into a log viewer for a solar installation company, a developer calls the Claude Compliance API's Activity Feed, `GET /v1/compliance/activities`, and receives a 403 `permission_error`:

```text
Missing required scopes. Got: ['read:compliance_user_data'] Needed one of: ['read:compliance_activities', 'read:org_audit']
```

The endpoint accepts either listed scope (a permission carried by the key), and this key has neither. Two paths commonly lead to the error. A Compliance Access Key (`sk-ant-api01-...`) may have been created without `read:compliance_activities`. Or a Claude Console Admin API key (`sk-ant-admin01-...`) may have been created while the Compliance API was not enabled for the organization, in which case it does not carry the scope.

Compliance Access Key scopes are immutable after creation. The developer either creates a new key that includes `read:compliance_activities` or uses a Console Admin API key that carries it, meaning one created while the Compliance API was enabled.